**SSH keys in the Claude Desktop on 3P configuration**

These Capabilities keys manage SSH in Claude Desktop on 3P (third-party) and also work with Admin Console deployments:

- `sshHostAllowlist`: SSH host allowlist
- `sshConfigs`: SSH connections
- `sshClientPath`: SSH client program
- `sshTransport`: SSH connection engine
- `sshHostSandboxUnavailable`: When the sandbox cannot start on an SSH host
- `remoteFileDownloads`: SSH and WSL file downloads

One more SSH key, `sshHostProgramsPreinstalled` (Use preinstalled programs on SSH hosts), has no Admin Console badge.